**Q: When setup for the Claude Enterprise MCP tunnel generates its own certificate authority, what kind of key is it? I've been assuming RSA.**

It is ECDSA P-384. In MCP tunnel release 3.0.0 for Claude Enterprise, a certificate authority (CA) that the setup component creates uses the ECDSA algorithm with the P-384 curve, so update any notes that list it as RSA.

Two conditions are attached to that statement. It describes a CA created by the setup component, and it is given for release 3.0.0, which came out December 15, 2026. The setup component runs from the proxy image, `tunnel-gateway`, which is at `v1.0.0` in that release. To confirm the release of an install made with `helm`, run `helm list -n mcp-tunnel` and look for chart version `3.0.0`.